**What's bundled in the Crossword Puzzle Maker plugin, and does it connect to anything?**

The Claude marketplace listing for Crossword Puzzle Maker, made by Pagespool, shows two components under "What's included". One is named "Pagespool for genxword", and it is the part with an outside connection: it connects to `api.pagespool.com`. The other is named `crossword-puzzle-maker`, and its description says to use it when someone wants a crossword puzzle to print. Together they make up the plugin that lets you ask Claude for a crossword and receive a sheet with the grid, the clues and the answers.